Priya maintains a handful of open-source libraries, and twice this month she has discovered mid-release that her command-line access to GitHub had quietly stopped working. She wants something that tests it every day, before she needs it.

GitHub CLI Health Check is a plugin for that job. It is listed in the Claude marketplace at claude.com/marketplace/plugins/github-cli-health-check, where the listing describes it as a "Dual-path daily GitHub CLI health check." The GitHub CLI is the command-line tool invoked as `gh`, and the plugin tests it on a daily schedule.

"Dual-path" means the check runs in two places: once as a Claude Code cloud Routine and once as a Cowork scheduled task. Priya can open the marketplace page and select "Add to Claude" to get it.